**Questions and Answers on the Local Falcon Plugin's Tools for Claude**

*What data does the plugin reach?*
According to its listing in the Claude marketplace, Local Falcon connects Claude to real-time local search data across Google Maps, Apple Maps, and AI search platforms.

*Which tools act on campaigns?*
Five listed tools are named for campaign actions: `createLocalFalconCampaign`, `runLocalFalconCampaign`, `pauseLocalFalconCampaign`, `resumeLocalFalconCampaign` and `reactivateLocalFalconCampaign`. Campaign reports have two further tools, `listLocalFalconCampaignReports` and `getLocalFalconCampaignReport`.

*Are there tools for Falcon Guard?*
Yes. Falcon Guard is the name shared by a group of Local Falcon tools that refer to locations, protection and Guard reports. The action tools are `addLocationsToFalconGuard`, `pauseFalconGuardProtection`, `resumeFalconGuardProtection` and `removeFalconGuardProtection`. Guard reports are covered by `listLocalFalconGuardReports` and `getLocalFalconGuardReport`.

*How are trend, location and keyword reports handled?*
Each of the three types has one list tool and one get tool. Trends use `listLocalFalconTrendReports` with `getLocalFalconTrendReport`. Locations use `listLocalFalconLocationReports` with `getLocalFalconLocationReport`. Keywords use `listLocalFalconKeywordReports` with `getLocalFalconKeywordReport`.

*Is there a list tool for competitor reports?*
No competitor tool named in the listing starts with "list". Local Falcon's competitor report tools are `getLocalFalconCompetitorReports`, in the plural, and `getLocalFalconCompetitorReport`, in the singular.

*Which groups have pause and resume tools?*
Among the tools that the listing names, campaigns and Falcon Guard protection each have a pause tool and a resume tool. The trend, location, keyword and competitor groups are shown with report tools only.